The `tool_choice` parameter, which governs whether Claude must call a tool, accepts only `auto` or `none` on a Claude API request that has extended thinking enabled. Extended thinking is the deprecated setting that gives earlier models, such as `claude-opus-4-5-20251101`, a fixed thinking budget through `budget_tokens`. The other options, `any` and a named tool, force tool use, and the API rejects them with a 400 `invalid_request_error`:

```text
Thinking may not be enabled when tool_choice forces tool use.
```

Switching `tool_choice` to `auto` or `none` clears the error.